**Q: Sections in the brief from the campaign-plan skill?**

A: The campaign-plan skill in Anthropic's Marketing plugin produces a campaign brief with ten sections, in this order:

1. Campaign Overview
2. Target Audience
3. Key Messages
4. Channel Strategy
5. Content Calendar
6. Content Pieces Needed
7. Success Metrics
8. Budget Allocation
9. Risks and Mitigations
10. Next Steps

One of the ten is conditional. Budget Allocation is included only if the user provided a budget, which is an optional input to the skill. The opening Campaign Overview suggests a campaign name, summarizes the campaign in one sentence, and states the primary objective with a specific, measurable goal.